A confirmed list of components is the result of one stage in plugin-dev's guided workflow for Claude Code plugins. To reach it, Claude identifies the number of components of each type, the job of each, and roughly how each is triggered or used. It shows the user a table with three columns and asks for confirmation or adjustments:

```
| Component Type | Count | Purpose |
```

One prerequisite is mandatory: the plugin-structure skill has to be loaded through the Skill tool beforehand, so that Claude understands the component types. The stage is Component Planning, Phase 2 of `/plugin-dev:create-plugin`.